**Why a Claude Code teammate starts implementing without a plan review**

A teammate spawned in plan mode can go straight from planning to implementation with no review by the lead session. In the experimental agent teams feature of Claude Code (turned on with `CLAUDE_CODE_EXPERIMENTAL_AGENT_TEAMS=1`), this happens whenever you have left the teammate's permission mode as it was at spawn. The teammate then exits plan mode and works under whatever permission mode the lead currently has, except that a lead in plan mode results in Manual. The trigger is the plan approval request, which the teammate sends to the lead once planning is done and which Claude Code approves on arrival.